Two questions about French businesses are which establishments a company has, with the SIRET number of each, and which companies a particular person manages. A Claude user can get answers to both from one marketplace plugin whose data comes from the Registre National des Entreprises (RNE). It lists a company's establishments and SIRETs and finds all the companies run by a given person, and it is called Contract-Factory — Sociétés & SIREN.